When a Claude Agent SDK session resumed from a `SessionStore` comes back with its main transcript but none of its subagent transcripts, check whether the adapter offers a way for the SDK to find them. During resume, the SDK discovers subagent transcripts through an optional method, and with that method undefined it restores the main transcript alone. The method is `listSubkeys` in TypeScript and `list_subkeys` in Python, where it is declared like this:

```python
async def list_subkeys(self, key: SessionListSubkeysKey) -> list[str]: ...
```